In Anthropic's anthropics/financial-services repository, the comps-analysis skill suggests default typography for the comparable company analysis spreadsheets that Claude builds. The font family is Times New Roman, which the skill describes as "professional, readable, industry standard". Data cells are set at 11pt and headers at 12pt. Bold text is applied to section headers, company names and statistic labels. These are suggestions only, and a user's preferences or an uploaded template override them.